A log line written around HTTP requests in the Anthropic PHP SDK may appear more than once for a single `$client->messages->create()` call. The cause is retries: each attempt, first or repeated, passes through your code again. This follows from where middleware is placed, which is within the SDK's retry loop, running per HTTP attempt and not per method call.